An engineering lead at a firm that quotes prices at very high speed is interested in AI agents but will not accept anything that could slow the path an order travels. She wants to know whether there is useful work that leaves that path alone. Anthropic's guide "The AI Investment Firm" addresses market making and high-frequency trading firms by recommending that they start with Claude on engineering, incident investigation and post-trade analysis. The distinctive process it describes is forensics over logs and tick data, the records of market price updates. It sets a clear boundary as well: "Agents stay out of the latency-critical path." Her team could point Claude at reconstructing an incident from logs or reviewing trades afterward, while live execution runs without agents in it.